An engineer building a sports-coaching tool wants to work with raw video data in his Windows app. As soon as he uses the raw data class from the Zoom Video SDK for Windows, the compiler says it does not recognize the name:

```
error C2065: 'YUVRawDataI420': undeclared identifier
```

According to the Build Errors Guide in the Zoom plugin (in Anthropic's knowledge-work-plugins repository), the `YUVRawDataI420` class is only forward-declared in some headers. A forward declaration names a class without giving its full definition.

The fix is to include the raw data definition header:

```cpp
#include "zoom_sdk_raw_data_def.h"
```

In the guide's required include order, this line comes last among the SDK headers, after `zoom_video_sdk_api.h`, `zoom_video_sdk_interface.h` and `zoom_video_sdk_delegate_interface.h`.